**The manifest signature checked out. How do I confirm that my actual Claude Code binary matches?**

*Also, can I check the copy that's already installed?*

Compute the binary's SHA256 checksum and compare it with the value at `platforms.<platform>.checksum` in the verified `manifest.json`. These commands assume that the binary is in the current directory.

Linux:

```bash
sha256sum claude
```

macOS:

```bash
shasum -a 256 claude
```

Windows PowerShell:

```powershell
(Get-FileHash claude.exe -Algorithm SHA256).Hash.ToLower()
```

An installed native binary can be checked too. Point the command at `~/.local/share/claude/versions/VERSION`, substituting the release number whose manifest you downloaded, such as `2.1.89`.